**Worked example: sharing a Claude project with a launch team**

Priya leads product marketing at a company on Claude's Team plan. She wants a project, a Claude workspace with its own chats, instructions and knowledge base, for an upcoming launch.

She hovers over the left sidebar, clicks "Projects," and then clicks "+ New Project" in the upper right corner. She names it "Q4 Marketing Campaign" and writes a short description. As a Claude for Work user (Team and Enterprise plans), she can keep it private or share it with her organization.

Her product specs are in Google Drive. Adding Drive files to a knowledge base requires a connected Drive and, on Team and Enterprise plans, an Owner who has enabled it first. It is also limited to private projects. Because this project is meant for her team, Priya uploads PDF copies.

Next she clicks "Share" to the right of the project name and thinks about permission levels. Her two writers need Can edit, which lets them modify instructions, update knowledge, manage other members and contribute. She adds them by name. Eight sales colleagues only need to read the contents, access the knowledge and chat without changing anything, which is Can view. For them she pastes a list of email addresses to share in bulk. All ten receive an email notification and can open the project from their "Shared with you" tab.

Priya holds the third level, Owner, because she created the project. She controls everything, including who sees it. If she later wants the whole company to find it, she can share with "Everyone at [your organization]," and the project becomes discoverable in the "Organization" tab.